The Anthropic account team is the contact for a platform on Amazon Bedrock whose end customer has lost model access over unanswered Safety Cases. Under Enterprise Frontier Safeguards (EFS), a Safety Case is a file reporting possible misuse that the bucket holder should investigate and answer. An end customer might lose access to the models that EFS covers when two things are true together: their Cases go without a response, and Anthropic can't reach the platform. The platform asks the account team for that access back.